**What document confirms that a prospect's statements were received?**

A solo advisor has just been handed three statements by a couple thinking about moving their savings to her practice. Before she starts on any proposal, she wants a short document that shows what arrived and what she looked at.

Anthropic's Claude for Financial Advisors plugin, a set of ready-to-run workflows for Claude Cowork, has a template for this in its prospect-intake skill. The file is `skills/prospect-intake/templates/prospect-summary-template.md`, and it opens like this:

```markdown
# [Prospect Name] — What We Reviewed
**Prepared:** [date] · **Advisor:** [name]
```

Three numbered sections follow the header: Accounts in Scope, Holdings Snapshot and Total Assets Under Review. Together they list the accounts, name what each one holds and give a combined figure, which covers what she needs to confirm with the couple.